`agents_md_load` is a telemetry event that Claude Code's agents-md mod sends at the first context of a load under `claude-md-or-agents-md` and `claude-md-and-agents-md`. It has six properties: `mode`; `file_count`, the `AGENTS.md` files handed to the engine; `import_count`, their `@` imports; `total_content_length`; `yielded`, whether `claude-md-or-agents-md` stood down for a `CLAUDE.md` of the project's own; and `walk_failed`. With it goes one `$.telemetry.mark` for feature `agents_md`, either `ok` or `sad` with reason `walk_failed`.